**If Inference hooks denies an upload, does the audit entry tell me which file it was?**

Not directly. With file checks (beta) in Claude Enterprise, the Activity Feed record for a denied file states that it concerned a file and contains no other file data. The same holds for a record of a file that proceeded because no verdict could be obtained from your AI security server.

For a denial, there is a way to dig further. Denial records include identifiers that let you join each one to the matching record in your own system, so you can look up whatever your server stored about that verdict.